**I'm new to managing Claude Desktop. Our developers asked whether it can use a particular SSH program on their machines. Is there anything configurable there?**

Two managed configuration keys cover SSH client choice, and both were released as beta. `sshClientPath`, a string naming the SSH client program, arrived in Claude Desktop v1.46388.1 (2026-09-04). `sshTransport`, an enum selecting the SSH connection engine, followed in v1.52386.0 (2026-09-10) and accepts `auto`, `system-openssh` or `builtin`. Deploy those names as they are through MDM (device management, by plist or registry). In JSON configuration, whether a local file or bootstrap remote configuration, both belong under `codeSurface`:

```json
{
  "codeSurface": {
    "sshClientPath": "<string>",
    "sshTransport": "system-openssh"
  }
}
```